ML-DSA-65 support in your own verifier for the Access Transparency log (beta, Compliance API) changes what a checkpoint must carry. Such a verifier should require the ML-DSA-65 signature as well as the ECDSA one on each checkpoint, the signed statement committing to the log's entries. One exception is tied to a date: before February 12, 2027, accept a checkpoint that has no ML-DSA-65 signature. The key itself starts signing on February 5, 2027.